**Q: I'm poking around Anthropic's Small Business plugin. Does the invoice-chase skill come with any example of a soft reminder for a customer who normally pays on time?**

It does. The invoice-chase skill, in the anthropics/knowledge-work-plugins repository, includes a reference file titled "Gentle Reminder — Good Customer Example" (`small-business/skills/invoice-chase/reference/examples/gentle-reminder.md`). The file sets up a sample scenario with a made-up customer, Acme Corp, whose USD 1,200 invoice is 18 days past due and who paid on time in 5 of 5 prior invoices. That customer gets the score `good-payer`, and the tone assigned to the reminder is Gentle. A sample email and a short list of reasons it works follow the scenario.